**Should tokens be refreshed right after clicking Save?**

Not yet. A back end that renews customers' OAuth tokens immediately after its Linked billing app (beta) is pointed at another workspace may get tokens tied to the one it is leaving, and archiving that one revokes the tokens that run there. The cause is propagation: `auth.claude.com` learns of the change only after a few minutes. Holding off for that long is a required step whenever the app's default workspace, home to requests made with customers' own access tokens, is changed.